**Do I need to write a Dockerfile for the Python sample server in the MCP tunnels walkthrough?**

No Dockerfile is involved. The quickstart for MCP tunnels on Claude Platform, a research preview feature for reaching private MCP servers from Claude, runs its sample server on a stock Python image:

```yaml
hello-mcp:
  image: python:3.13-slim
  working_dir: /app
  volumes:
    - ./hello_server.py:/app/hello_server.py:ro
  command: sh -c "pip install --quiet mcp && python hello_server.py"
  restart: unless-stopped
```

The `hello-mcp` service starts from `python:3.13-slim` and works in `/app`. Your local server script, `hello_server.py`, is mounted there read-only. The command first installs the `mcp` package with pip and then runs the script.